Even the shortest upgrade, from Claude Opus 5.5 to Claude Opus 5.6, can involve more than request code. Thinking and tool choice settings carry over between those two models, yet an organization that uses a cloud platform, or one that has zero data retention (ZDR), still has a condition to satisfy. A team coming from Claude Opus 4.1 or Claude Sonnet 5.6 faces the identical condition. It is the data retention requirement for Claude Opus 5.6, and it holds for every starting model in a Messages API migration.